**Default methods of an allowing Bundle Domain (Claude Tag)**

A Claude Tag Bundle Domain is an entry on a Bundle that allows or blocks requests to hosts. When such an entry allows a named host, its default coverage is three HTTP methods: `GET`, `HEAD` and `OPTIONS`. Allowing the host also has a restricting side effect, because it stops other methods that only the environment had allowed. These entries are created through the beta Create Bundle Domain endpoint of the Claude API.